Carmen, a product manager who prototypes internal tools, has had the Claude desktop app open for weeks. Claude sends her suggestions for configuring her work, but where they should appear she sees "Couldn't show the setup proposal".

This message belongs to Claude Code Projects (public beta), the feature where one conversation with Claude coordinates a stream of related tasks. Claude sent **Setup recommendations**, and the app Carmen has open is older than those recommendations.

The remedy depends on where she is working. In a browser she would refresh the page, and in the desktop app, which is her case, she restarts the app. She can also ask Claude to propose the setup again.